**When the K-12 differentiation skill handles a science lesson, does its science mapping control how the pages look?**

No. The science reference file of the `k12-lesson-differentiation` skill, `plugin/skills/k12-lesson-differentiation/references/science.md` in Anthropic's GitHub repository anthropics/k12-teacher-skills, defines a mapping of science lesson content to fields in `differentiation.json`. Every path of the skill writes that mapping into `differentiation.json` at step 5a. Beyond that, the mapping decides two things: what the content is and which page carries it. The file says it never decides layout. The skill itself adapts an existing lesson into tiered versions for students below, at and above proficiency level.